A newly hired tender assistant at a Chilean transport company has just been given access to the team's procurement tools in Claude. Before asking about any tender, he wonders what the setup can do and how it is supposed to begin.

The Masnet plugin for Claude includes a skill for this, `masnet-primeros-pasos`, whose name means first steps. It holds the common rules for working with Masnet from the assistant, along with the first steps of the connection. Its description says to use it before the first query to Masnet in a conversation, and also when the person asks what can be done. His opening question is one of those cases, and the skill comes ahead of any search for tenders, prices or purchase orders.